The header `anthropic-beta: webhooks-2026-10-07` is mandatory on every `POST /v1/organizations/webhooks` request in the Claude API, the beta call that creates an organization webhook endpoint. Leaving it out produces a `404` response, exactly as if the API did not exist. Sending it is not enough by itself: Anthropic turns organization webhook endpoints on for each organization, and until that has happened for the caller's organization, requests also return `404`.